**Q: Our channel's credential in Claude Tag started getting a 403 from the service. There's a working credential for the same host on the workspace. Shouldn't Claude fail over to it?**

It won't, because Claude Tag has no credential fallback after a failure. Claude picks the credential from the narrowest scope that covers the request (channel, then workspace, then **Slack**, which spans every connected workspace and channel). If that winning credential gets a `401` or `403`, Claude does not retry with the next one.

The workspace credential comes into play in a different case: a request that the channel's credential doesn't cover, such as one outside the paths or HTTP methods it is limited to. A rejected request doesn't trigger that.